Turning an Excel financial model into a slide or a client email requires no rebuilding when context follows the analyst from one Microsoft app to the next. Anthropic describes a workflow in which the analyst updates the model, gets an explanation with cell-level citations, and then produces the slide or the email from it. This carrying of context across the suite is a feature of Claude for Microsoft 365.